**A smaller model as the reviewer**

A spreadsheet-modelling startup runs its agent on a highly capable model and would like a lighter one to look over formulas and offer tips before the agent finishes.

The advisor in Claude Managed Agents (beta), a model that the session's primary thread consults mid-turn, doesn't pair in that direction. Two rules govern the choice. The advisor model must meet a minimum capability level, and the agent's own model must not be more capable than its advisor. Models of equal capability can pair.

So the startup can pick an advisor that equals or exceeds the agent's model, or reverse the roles so that the less capable model does the work, as with a `claude-sonnet-5` agent advised by `claude-opus-5-6`. Valid pairings follow the advisor tool's model compatibility table, and saving an invalid one returns a 400 validation error. Amazon Bedrock has no advisor models.